**`initial_events` in Amazon Bedrock sessions with S3 resources**

`initial_events` carries the messages sent to a Claude Managed Agents session as it is created through the beta `POST /anthropic/v1/sessions` endpoint on Amazon Bedrock. When the session has an `s3_mount` or `s3_object` resource, including this field makes the request try to start the sandbox without waiting for it. A sandbox that does not start does not stop the session from being created. Whatever messages the session accepted from `initial_events` are kept, so do not send them a second time.